Sketching a plan for a language-flashcard app, Noor writes "use our own Google Cloud key for Claude" as a half-day task. She hasn't checked whether her organization is allowed to start.

The feature she wants is customer-managed encryption keys (CMEK) with Google Cloud KMS: her team creates the key, gives Anthropic access to it and puts it to use. It applies to Claude Platform, Claude Enterprise and Claude Models on Google Cloud (Anthropic managed). Whichever one the app runs on, three conditions have to be true on the Claude side first:

- CMEK is turned on for the organization.
- The Compliance API is on.
- Anthropic has approved the organization for Access Transparency.

The last condition is Anthropic's decision, so Noor checks all three before booking time with the engineer who will create the key.